**Named server (Claude Agent SDK, MCP)**

A named server is a Model Context Protocol (MCP) server that a Claude Agent SDK configuration refers to through one of its tools. Listing a single tool such as `mcp__github__list_issues`, or a wildcard such as `mcp__github__*`, names the `github` server. The listing can be in `allowedTools` or in a `permissions.allow` rule inside the `settings` option. Naming matters for the first-turn wait, the time a session's first turn holds for servers that are still connecting. Before Claude Code v2.1.284, naming a server had no effect on that wait.

```typescript
allowedTools: ["mcp__github__*"] // TypeScript: names the github server
```